**An IT lead changes jobs and still holds admin rights**

The IT lead of a company on Claude Enterprise (claude.ai) resigns, and the company's member-management tooling is built on the Admin API. That tooling can't take this person out, because removing admins from a Claude Enterprise organization isn't something the API offers. Someone has to do it on the web instead. The place for it is claude.ai organization settings, found at https://claude.ai/admin-settings.